**How to Find a Meeting and Retrieve Its Assets with the Zoom MCP Server**

These steps follow the tool reference of the Zoom plugin (`partner-built/zoom-plugin` in anthropics/knowledge-work-plugins) and use two read-only tools on the main Zoom MCP (Model Context Protocol) server.

**Step 1: Search.** Call `search_meetings`, the tool for semantic meeting discovery, which needs the scope (access permission) `meeting:read:search`. Every parameter is optional. A small keyword search could pass these arguments:

```json
{
  "q": "roadmap",
  "page_size": 20
}
```

To narrow by time, add `from` and `to`, which are UTC start and end datetimes. Without `page_size`, a page holds 50 results, and the maximum is 300. Use exactly these names: the current live schema has `q`, `from`, `to` and `page_size`, and older examples written with `query`, `startDate`, `endDate` or `pageSize` should not be relied on.

**Step 2: Page through results promptly.** Further pages are requested with `next_page_token`, which expires in 15 minutes.

**Step 3: Let the user pick.** The tool description of `get_meeting_assets` strongly prefers explicit user selection when a meeting is chosen from search results, so present the candidates and ask which one is meant.

**Step 4: Fetch the assets.** Call `get_meeting_assets`, which requires the scope `meeting:read:assets`. It acts as a hub for one meeting and retrieves its summary, recording, whiteboards, Zoom Docs and related artifacts. Its single required parameter is the string `meetingId`, either a numeric meeting number or a UUID, and the schema prefers the UUID when one is available. A UUID-style value that contains `/` or `//` may require double encoding.